`allowedAdminConsoleOrgUUIDs` and the gateway login keys are Claude Code login keys with no fallback to remote settings on a machine that has an MDM policy or managed settings file. Claude Code ignores a remote value for `allowedAdminConsoleOrgUUIDs`, and it doesn't use a remote value of the gateway login keys for the gateway sign-in. Remote settings are those delivered from claude.ai or by a Claude apps gateway. Set these keys in the MDM policy or file.